**I branch on HTTP status: 200 goes to the user, anything else goes to my error handler. Will that handle safety blocks on Claude Fable 5.2?**

No, a declined request would slip down your success path. Claude Fable 5.2 runs safety classifiers, and when they decline a request the API still returns HTTP 200. The signal is in the response body: `stop_reason`, the field that says why the response ended, is set to `"refusal"`. Add a check for `stop_reason: "refusal"` after your status check. To learn why the request was declined, read the `stop_details` object in the same response, which names the policy area that fired.